To fetch Zoom access tokens, cache them and serve requests, an Express app needs Zoom credentials, a Redis address and a listening port. The Zoom plugin for Claude (partner-built, in anthropics/knowledge-work-plugins) supplies these through five environment variables in its example "S2S OAuth with Redis Caching (Production Pattern)", where S2S means Server-to-Server. The account ID goes in `ZOOM_ACCOUNT_ID`, the client credentials in `ZOOM_CLIENT_ID` and `ZOOM_CLIENT_SECRET`, the cache address in `REDIS_URL` in the form `redis://YOUR_REDIS_HOST:6379`, and the port in `PORT=8080`. All five live in a `.env` file.